**Can my OAuth token ride in `x-api-key` like my old key did?** *Our little HTTP wrapper for Anthropic's Admin API hardcodes `x-api-key`. I'm adding support for `org:admin` tokens and would love to leave the header logic alone.*

The wrapper has to change for tokens. An `org:admin` OAuth token is sent in the `authorization` header with the `Bearer` scheme:

```
authorization: Bearer <token>
```

API keys are the flexible credential: the Admin API accepts one in either `x-api-key` or `authorization: Bearer`. You can therefore simplify the wrapper by sending both credential types as `authorization: Bearer`. Anthropic's own tools do this for keys in the SDK and `ant` CLI releases that send API version `2026-10-21`.